**Reading `cache_miss_reason.type`**

`cache_miss_reason.type`, nested under `diagnostics`, states where a Claude API request diverged from the one before it. It names one of four areas: the model, the system prompt, the tools, or the message history. The value appears on later turns, once there is a previous request to compare against. It is part of cache diagnostics, an opt-in feature that some platforms lack, and it depends on every request carrying a `diagnostics` object whose `previous_message_id` is `null` at first and the previous response's `id` afterward.